The Claude Academy enrollments endpoint, part of the Admin API, lists each member's record in each course on Claude Academy, Anthropic's site of courses on using Claude. Two conditions govern its availability. The organization must be a Claude Enterprise organization, since no other kind can use the endpoint. The organization must also not have HIPAA readiness enabled, because the endpoint isn't available to Claude Enterprise organizations that have it enabled.